A group therapy platform extracts attendance from session notes with the Claude API. To get one result per person, the developer builds a JSON schema with a property named after each participant:

```json
{"type": "object", "properties": {"Maria Lopez": {"type": "boolean"}}}
```

This places protected health information (PHI) where it must not go. With structured outputs, or tools with `strict: true`, the API compiles JSON schemas into grammars that are cached separately from message content. Even under HIPAA readiness, those cached schemas lack the PHI protections that prompts and responses receive. The restriction covers property names, `enum` values, `const` values, and `pattern` regular expressions.

A generic shape for each participant's record avoids the problem:

```json
{"type": "object", "properties": {"name": {"type": "string"}, "attended": {"type": "boolean"}}}
```

The participant names then appear only in message content.